**Q: I'd like my iPhone app to grab Zoom video frames itself, maybe for long sessions. Is that workable?**

You can receive frames, but long recordings are not recommended on iOS. The Raw Recording guide in the Zoom plugin, a partner-built plugin in Anthropic's knowledge-work-plugins repository, says raw data access on iOS is more limited than on desktop. It warns of higher battery consumption and says app performance may be affected. To get raw video, its example assigns a delegate to a `ZoomVideoSDKVideoCanvas` and implements a callback that receives each frame as a `CVPixelBuffer`:

```swift
let canvas = ZoomVideoSDKVideoCanvas()
canvas.delegate = self

func onRawDataFrameReceived(_ pixelBuffer: CVPixelBuffer) {
    // Process video frame
    // Note: Performance-intensive on mobile
}
```